The reddit-ads-action-plan skill is included in Reddit Ads Optimizer – Automations.app, a plugin for Claude with nine read-only skills. Its marketplace listing gives its job in one line: "Turn Reddit Ads evidence into a prioritized human-reviewed action plan." The input is evidence about Reddit Ads, and the output is a plan that is both prioritized and reviewed by a human.